**My Managed Agent already searches the web. How do I narrow it down?**

*I never added a search tool, yet it works. Now I'd like it limited to a few sites and tuned to my users' city.*

In Claude Managed Agents, web search is on by default as part of the agent toolset. Both adjustments go on that toolset's `web_search` entry.

For domain filtering, set `allowed_domains` to include results only from the sites you list, or `blocked_domains` to keep sites out. Provide one list, not both. For localization, the same entry accepts `user_location`, which tailors results to a user's location.

Some Messages API features are absent here: web search on Managed Agents comes without `max_uses`, `citations` or `cache_control`.